**GPLv3 section 5: Conveying Modified Source Versions**

Section 5 of the GNU General Public License v3.0 permits conveying a modified version in source code form under the terms of section 4, which governs verbatim copies, if further conditions are met. The work must carry prominent notices stating that it was modified, with a relevant date, and that it is released under the license and any conditions added under section 7. The entire work, as a whole, must be licensed under GPLv3 to anyone who comes into possession of a copy, regardless of how its parts are packaged. The anthropics/skills repository reproduces this license for FFmpeg 7.0.2 in THIRD_PARTY_NOTICES.md.